**I'm pretty new to all this. I've got some screenshots and a few PDFs I want Claude to look at, and I'd like to avoid attaching the same one over and over. Does Claude Academy teach that anywhere?**

Yes. Look at the course "Give Claude the right context" on Claude Academy and start with its first module, "Put a file in a request". It has two lessons that match your two needs. "Send Claude an image or a PDF" covers getting your screenshots and PDFs into a request. The second lesson, "Reuse a file with the Files API", covers using the same file again, and the Files API is the feature name to look for.